**Sending a small file from an MCP server to a client**

When a Model Context Protocol (MCP) server has a small file to deliver to a client, it does not need to wait for anything from the File Uploads Working Group. That group's charter excludes this case from its scope on the grounds that the protocol handles it already. The existing mechanisms that do the job are MCP Resources and `BlobResourceContents`.